An oral history project has 2,400 recordings to transcribe, and its volunteer developer plans to name every file in one bulk request to Zoom, along with a long list of filename patterns to skip. Before writing the script, he checks how large such a request may be.

The Scribe API reference in the Zoom plugin for Claude records the current limits that it observed in Zoom's sources for the Zoom AI Services Scribe API. A batch manifest, the list of file URIs given in a job's `input`, holds at most `1000` file URIs. The wildcard pattern filters `include_globs` and `exclude_globs` each accept at most `10` items.

With 2,400 files, one manifest is not enough, so he splits the list across three jobs submitted with `POST /aiservices/scribe/jobs`. He also trims his skip patterns so that `exclude_globs` has no more than 10 entries.